**Zoom Video SDK iOS: register listeners before joining, right? What's the full order?**

Yes, listeners come in the very first step. The Video SDK iOS preflight runbook in the partner-built Zoom plugin, found in Anthropic's knowledge-work-plugins repository, gives this lifecycle order:

1. Initialize the SDK client/context and register event listeners.
2. Generate or fetch the session token from the backend.
3. Join the session and establish media streams.
4. Handle participant, media and control events during the active session.

Listener registration therefore precedes both the token request and the join. The runbook asks you to confirm this order before moving on to deep debugging.